`listUsers({ page_size: 300 })` is how the Zoom plugin's rate-limits reference, in Anthropic's knowledge-work-plugins repository, illustrates batching. A paginated list endpoint returns users in 1 API call, while calling `getUser` once for each user costs N API calls. The reference advises Zoom list endpoints with pagination over individual fetches.

```javascript
// DON'T: Fetch users one by one
for (const userId of userIds) {
  const user = await getUser(userId);  // N API calls
}

// DO: Fetch users in batches
const users = await listUsers({ page_size: 300 });  // 1 API call
```